Teams that call Claude through a cloud provider can resume a turn there as well as on the Claude API. Microsoft Foundry, Claude Platform on AWS, and both the Anthropic managed and Google managed versions of Claude Models on Google Cloud have the capability in beta. Amazon Bedrock and Amazon Bedrock (bedrock-runtime) have it in beta too, except in AWS GovCloud, with bedrock-runtime limited to InvokeModel. The feature is Resumable Messages, which is also in beta on the Claude API.